**I'm building a small report of when each custom role in our Claude Enterprise organization was last changed. Does the API expose timestamps?**

Yes. `GET /v1/organizations/rbac_roles` returns the organization's custom roles, and each `rbac_role` object carries `id`, `display_name`, `created_at` and `updated_at`. The call needs an Enterprise Admin API key with the `read:members` scope. One entry in the response's `data` array looks like this:

```json
{
  "type": "rbac_role",
  "id": "rbac_role_01CdEfGhIjKlMnOpQrStUv",
  "display_name": "Engineering base",
  "created_at": "2026-03-18T10:01:42Z",
  "updated_at": "2026-05-02T08:55:09Z"
}
```

In the Python SDK, the method sits under the `beta` namespace:

```python
client = anthropic.Anthropic()

roles = client.beta.organization.rbac_roles.list(limit=20)

for role in roles:
    print(f"{role.id}: {role.display_name}")
```

The `updated_at` field is the one your report needs.